The `supplier-escape-to-alternate-source` skill, part of Anthropic's Claude for Manufacturing plugin, runs from a defect traced to purchased material through to a request for quote (RFQ) for an alternate supplier. Its output rule tells Claude to print every document it produces in the reply, in full. Claude may also save a copy as a Word or Excel file, following the plugin's `shared/replies.md`, but never as `.txt`. Handing over a file in place of the reply is not allowed, since a document that exists only on disk has been neither seen nor checked by the person.